# Comparing the Five Skills of Anthropic's Marketing Plugin

The Marketing plugin in Anthropic's knowledge-work-plugins repository includes five skills, each covering the methods and materials of one marketing subject. They are `content-creation`, `campaign-planning`, `brand-voice`, `competitive-analysis` and `performance-analytics`.

| Skill | Subject | What it covers |
|---|---|---|
| `content-creation` | Writing | Content type templates, writing best practices by channel, SEO fundamentals, headline formulas, CTA guidance |
| `campaign-planning` | Campaigns | Campaign frameworks, channel selection, content calendar creation, budget allocation, success metrics |
| `brand-voice` | Brand consistency | Brand voice documentation, voice attributes, tone adaptation, style guide enforcement, terminology management |
| `competitive-analysis` | Competitors | Competitive research methodology, messaging comparison, content gap analysis, positioning, battlecard creation |
| `performance-analytics` | Results | Key metrics by channel, reporting templates, trend analysis, attribution modeling, optimization frameworks |

In the table, SEO means search engine optimization and CTA means call to action.

Channels appear in three of the skills, each time for a different purpose. The `content-creation` skill treats how to write for a channel, `campaign-planning` treats which channels to select, and `performance-analytics` treats the key metrics for each one.

Metrics appear in two: success metrics sit in `campaign-planning`, and key metrics by channel sit in `performance-analytics`. Templates are also divided, with content type templates in `content-creation` and reporting templates in `performance-analytics`.

Some topics are listed under a single skill. Budget allocation belongs to `campaign-planning`, battlecard creation to `competitive-analysis`, terminology management to `brand-voice` and attribution modeling to `performance-analytics`.